Anneke usually talks to Claude out loud in one language, but today she wants to use a different one while meeting her partner's grandmother in person. When she asks Claude on her phone to help translate, the card that appears lists her usual spoken language as hers.

That default comes from voice mode. In Claude's live translation, a person's own language starts as the one set for voice mode. Anneke can change it by tapping that language on the card before she taps "Start," and she can change the grandmother's language the same way.

To find out whether both languages are covered, she can check the voice mode language list, because live translation supports the same languages as voice mode. Live translation is in beta on Pro, Max, and Ultra plans, in Claude for iOS (iPhone only) and Claude for Android.